One edit to an early turn can produce failures for the rest of a conversation. On Claude API models with preserved thinking, including Opus 5.5+ and Claude Haiku 5.5, the edit invalidates each thinking block after it, and those blocks are refused whenever a subsequent request includes them. Counting events therefore inflates the problem. What shows the real impact is whether a conversation broke and at which turn, so production monitoring should alert once per conversation, on its first `prefix_binding_mismatch` entry.